**Wouldn't a model swap be obvious?**

*Asked:* I've been assuming that if some other model handled my Claude API eval requests, I'd get an error or a warning, or at least notice odd scores. So I skip checking. Reasonable?

*Answered:* That assumption is unsafe. Substitution can be silent, and the `model` field in the response may be the only place where it shows. The stakes are high too: a score produced by the wrong model measures nothing, however plausible the number looks.

Check `model` on each response. As an independent confirmation, where your provider exposes usage or billing records, compare the eval's aggregate against those records. Doing that cross-check once is enough.